Skills supplied by MCP servers, available in Claude Code v2.1.331 or later, are easier for an organization to switch off than on. One admin source of any rank can disable them for every server except claude.ai connectors by setting `true`. Enabling them takes a `false` in whichever admin source ranks highest among those deployed, where remote settings outrank MDM policy and MDM policy outranks managed settings files. Writing `false` to the user-writable HKCU registry has no effect. The managed settings key is `disableDirectMcpSkills`.